A processed `user.tool_confirmation` in Claude Managed Agents carries an allow or a deny for a paused tool call, but it is no evidence that a person made the choice. The event is an ordinary API send, shown here in Python. Any script that can use an API key, a Claude API access token or a self-hosted worker's cloud credentials can send it and approve its own call. Those three kinds of credential therefore have to stay out of the script's reach.

```python
client.beta.sessions.events.send(
    session.id,
    events=[
        {
            "type": "user.tool_confirmation",
            "tool_use_id": event.id,
            "result": "allow",
        },
    ],
)
```